An equity analyst who needs earnings analyzed, a financial model updated and a summary slide built can hand all three steps to Claude and never change tools, according to Anthropic. Should the inputs change, Anthropic says the remainder of the workflow is updated by Claude automatically. This scenario is the example Anthropic gave for Claude working across Excel and PowerPoint, a capability it announced among its Cowork updates for finance.